To remember which branch and which team each assistant belongs to, a gym chain's developer keeps a spreadsheet, and has started cramming those labels into the assistants' titles.

Claude Managed Agents gives each kind of information its own field on the agent object, the saved configuration that sessions start from. `name` is a required human-readable string. `description` is an optional string that describes the agent. `system` is an optional string holding the system prompt. `metadata` is an optional object for arbitrary key-value pairs, which suits the spreadsheet's columns.

```json
{
  "name": "Membership helper",
  "model": "claude-opus-5-6",
  "description": "Answers membership and class-pass questions.",
  "system": "Answer members briefly and politely.",
  "metadata": {"branch": "riverside", "team": "member-services"}
}
```

This body goes to `POST /v1/agents`. `model` is included because it is the only other required field.